A 409 gets another attempt from a Claude SDK by default, while a 404 does not. The default list consists of 408, 409, 429, everything from 500 up, connection errors, and timeouts. The response can overrule that list with a header whose value is `true` or `false`, named `x-should-retry`. Go developers should expect fewer retries on some create methods, because the Go SDK applies narrower conditions to them.